An accounting software reseller holds several accounts with one CRM provider, one per region. All of them sit behind the same MCP server address, and its lead-routing agent on Claude Managed Agents must land in the right one.

Workload authorization grants (beta, available by request) let the agent call that server under its own identity, and the `wag` credential has an optional field for this case. `aud_tenant` holds the identifier of your account on the authorization server:

```json
{
  "type": "wag",
  "mcp_server_url": "https://mcp.example.com/mcp",
  "aud_tenant": "acme-prod"
}
```

Set it when the server requires one, which typically happens when you have several accounts on a single server. The provider's documentation says whether it's needed. The value is immutable, so pointing the agent at another account means replacing the credential.